After updating, a plugin maintainer finds that some of his tests fail although he changed no code. The failing tests check, field by field, the record of where a call came from.

That record is `next.origin`, and Claude Code 2.1.333 extended it. On a mod's own `$` calls (a mod being an extension that hooks into Claude Code), `next.origin` gained `pluginId`, plus `isOfficial` where it applies. The changelog warns that mod tests comparing that origin exactly need the new fields, so he adds them to his expected values.

The same release added `agentId` and `tool_use_id` to `next.origin` on the events of a noun, an object that a mod provides for other mods to call. With those two fields, a hook can tell which subagent or which tool call asked.